The text editor tool, with which Claude views, creates and edits text files, is stable on all seven of its supported platforms: Claude API, Amazon Bedrock, Amazon Bedrock (bedrock-runtime), Claude Platform on AWS, Claude Models on Google Cloud (Anthropic managed), Claude Models on Google Cloud (Google managed) and Microsoft Foundry. The tool is also eligible for ZDR, short for zero data retention, with the exception that restrictions apply to Covered Models.